The secrets file of a Claude Tag self-hosted Agent Proxy is one source of the credentials the proxy adds to requests from sessions in a self-hosted environment. Each entry names two things: where the proxy reads the secret and which hosts the secret may be sent to. The location can be a file or an environment variable, for example, or AWS Secrets Manager or Google Cloud Secret Manager. The proxy reads the secret itself. To use an entry, a credential refers to it by its id.